Priya is refactoring a billing service with Claude Code, and her sessions run for hours. The conversation keeps growing, her instruction files have swollen over months, and each new session begins without a clear picture of where things stand. She wants one add-on that deals with all three.

Long Session, a plugin listed on the Claude marketplace at claude.com/marketplace/plugins/long-session, describes itself as doing these jobs. First, it tells Claude to write a handoff, a document that lets a fresh session carry on the work, when the context passes a token threshold. Second, it checks CLAUDE.md and skill files against size budgets. Third, it adds a measured git and handoff board at session start. Priya can get it through the "Add to Claude" link on the plugin's marketplace page.